Claude Desktop 20.10192.0 is the minimum version at which automatic import, the copy of earlier work into an Enterprise Admin Console organization, preserves users' choices about plugins that the organization installs automatically. On that version or later, a user's choice to turn off or remove such a plugin carries over. On earlier versions, these plugins are installed and turned on again after the move.